Claude Sonnet 4.6 (`claude-sonnet-4-6`) takes text and images as input and responds in text. Two token limits apply to it. The context window holds 1M tokens, and max output is 128K tokens on the synchronous Messages API. The 128K figure is specific to synchronous requests; the Message Batches API has a separate, higher output limit of 300K tokens for this model, in beta.